**Hooks and Mods in Claude Code Compared**

Hooks and mods are two ways to get more control over Claude Code. Mods are the newer of the two: Anthropic announced them on October 1, 2026, as small functions, written in TypeScript, that alter how Claude Code works. The company's stated reason was that developers had asked for more control without having to wait for Anthropic to ship a feature. Hooks had given users some of that control, but Anthropic named three things that they cannot do.

| Ability | Hooks | Mods |
|---|---|---|
| Rewrite events | No | Yes |
| Draw new UI | No | Yes |
| Replace features | No | Yes |

**Rewriting events.** An event is what Claude Code emits whenever it does something, such as calling a tool. Rewriting a prompt is one of the changes a mod can make.

**Drawing UI.** A mod can edit or replace a piece of the interface that Claude Code draws, such as a tool result or a question from Claude. It can also add buttons and inputs, and other mods can respond when the user presses them. At launch, a mod could target the terminal, the desktop app, or both.

**Replacing features.** Some of Claude Code's built-in features now ship as mods themselves. The `/diff` feature is one, so a user can switch it off in `/plugin` or substitute a version of their own. Anthropic said it plans to move more built-in features to mods over time, so that users can pare Claude Code down to a small core and add back only what they want.

Beyond these three abilities, a mod can add entirely new functionality. Before launch, Anthropic shared the design for mods on GitHub to gather feedback from developers.